`/one-pager`, a command in the Investment Banking plugin of Anthropic's anthropics/financial-services repository, carries out profile creation by loading the `strip-profile` skill:

```
skill: "strip-profile"
```

A strip profile is a one-page company summary for pitch books and deal materials. The first part of this step clarifies requirements: Claude confirms the single-slide (one-pager) format and asks the user about any specific focus areas.